**The roster of configured MCP servers**

Your roster is the set of Model Context Protocol (MCP) servers configured in your client, and it should stay small. All configured servers share the model's context. As a result, every server you add extends the surface that the other servers are exposed to, and a malicious one can influence how the agent uses the tools of the rest. Installing a few servers and removing those you no longer use keeps that surface limited.